**`ttlMs` on paginated MCP responses**

`ttlMs` is the time-to-live field of the Model Context Protocol (MCP): an integer number of milliseconds for which a client may consider a result fresh. In the 2026-07-28 specification, every page response of a paginated list has its own `ttlMs`. The freshness clock for a page begins when that particular page is received, so the freshness test is applied separately to each page:

```
now < t_received + ttlMs
```

Here `t_received` is the local time at which the client received that page.